**Q: I have a short cron script in PHP and don't want a long-lived SSE connection. How can it check on a Claude Managed Agents session periodically?**

Poll the session's event list. The beta `events->list()` method takes the session ID, and `pagingEachItem()` lets you iterate the results one event at a time. Every event exposes `$event->type` and `$event->id`:

```php
foreach ($client->beta->sessions->events->list($session->id)->pagingEachItem() as $event) {
    echo "{$event->type}: {$event->id}\n";
}
```

Branch on the type, for example `agent.message` or `session.status_idle`, and store the IDs if you want the next run to skip events it has already processed. This call works with the SDK's default HTTP client. The streaming Guzzle transporter is needed only for `streamStream()`, the live alternative to polling.